For a demo at a meetup, Desh wants Terraform to pull just a handful of memory stores, since the full list would scroll off the screen. He is using `anthropic_beta_bedrock_memory_stores`, a data source in the Anthropic Terraform provider (public beta). Its optional `max_items` argument, a Number, sets the maximum number of items to fetch.

```hcl
data "anthropic_beta_bedrock_memory_stores" "demo" {
  max_items = 5
}
```

This block fetches at most five memory stores into the read-only `items` list. Zero needs care: `max_items = 0` does not return an empty list. If the argument is unset or 0, all items are fetched. After the demo, Desh can get the complete list back either by deleting the line or by setting the value to 0.